**Q: Setup steps for using Claude inside an app built on Apple's Foundation Models framework?**

Anthropic's June 8, 2026 announcement gives three steps:

1. Add Anthropic's Swift package, which provides Foundation Models framework support for Claude, to the project.
2. Sign in with an Anthropic API key.
3. Pass typed outputs from Apple's on-device pass into a Claude request.

The typed outputs in the third step are the Swift values that Apple's framework returns from `@Generable` annotations after its on-device model has done the first round of work. From there, the package handles streaming, tool calls and structured responses back into the app's SwiftUI view.